**Q: We have several versions of our brand guide scattered around Box. How is the Brand Voice plugin supposed to find the current one and narrow things down?**

For the version problem, the Box tips in Tribe AI's Brand Voice plugin say to search for recently modified brand documents, since that is how to find the latest version. For location, the discover-brand skill is told to check shared folders with company-wide access and to look for folders shared with the marketing or brand team. To narrow results further, it can use Box metadata search, which filters files by content type or by custom attributes.